Writers using a screenplay-collaboration tool can go back and fix a character's name in something they typed ten turns ago. The app patches the stored message, resends the whole conversation with Claude's earlier thinking included, and sometimes receives a 400 error.

This happens on Claude models with preserved thinking. Editing an earlier message invalidates the thinking blocks that come after it, and so does editing the system prompt or the tools. A Claude API request that sends the invalidated blocks back can be rejected with a 400.

The fix is to leave earlier content untouched and put the change at the end of the conversation. The app can append a message such as "The detective is now called Marisol; use that name from here on." New instructions that would otherwise have gone into a rewritten system prompt, and changes to tools, should likewise arrive by appending a message.